Tomasz, an engineering manager, keeps a short inventory of every add-on that his developers install. One of them has asked for a monitoring add-on from the Claude marketplace, and Tomasz wants to record exactly what comes with it before he agrees.

The add-on is the Checkly plugin, and its listing at claude.com/marketplace/plugins/checkly names two skills under "What's included". The first is `checkly`, which is for setting up, creating, testing and managing monitoring checks using the Checkly CLI, Checkly's command-line tool. The second is `playwright-best-practices-for-agents`, which holds agent-first best practices for writing, structuring, debugging and stabilizing Playwright tests in TypeScript/JavaScript. Tomasz therefore writes one line for the plugin and two lines beneath it, one for each skill, noting that the first concerns monitoring checks and the second concerns Playwright tests.